# Worked example: following one titles request from call to screen

A developer asks Claude Opus 5.6 for a database migration plan through the Claude Messages API and wants progress shown during the reasoning. She uses thinking titles, the beta feature that streams short lines saying what Claude is working on. Her call with the Python SDK:

```python
client = anthropic.Anthropic()

with client.beta.messages.stream(
    model="claude-opus-5-6",
    max_tokens=16000,
    betas=["thinking-display-titles-2026-12-01"],
    thinking={"type": "adaptive", "display": "titles"},
    messages=[
        {
            "role": "user",
            "content": "In five steps, plan a no-downtime move of a 2 TB orders table.",
        }
    ],
) as stream:
    for event in stream:
        if event.type == "thinking":
            print(event.thinking, end="", flush=True)
        elif event.type == "text":
            print(event.text, end="", flush=True)
```

One of the raw events looks like this:

```sse
event: content_block_delta
data: {"type":"content_block_delta","index":0,"delta":{"type":"thinking_delta","thinking":"Outlining the bulk copy and change capture step.\n"}}
```

The SDK loop sees it as a `"thinking"` event and prints the line. The plan itself reaches her through the `"text"` branch.

Suppose the titles then stop and no answer text has started. She does not conclude that the request has hung, since titles can end before the reasoning does. For continued feedback during such a gap, she can add an estimated token count to this same stream.

Before reusing the code elsewhere, she notes its availability. The beta covers the Claude API, Amazon Bedrock, Claude Platform on AWS, Claude Models on Google Cloud (Anthropic managed and Google managed) and Microsoft Foundry, though Bedrock's `bedrock-runtime` endpoint might return a 400 error for the header with Claude 4.6 and earlier models. The feature is also eligible for zero data retention, subject to restrictions on Covered Models.